**Q: My understanding is that Anthropic's ux-copy skill changes its tone depending on the kind of message, so an error won't sound like a success toast. Have I got that right?**

You have. The ux-copy skill in Anthropic's Design plugin says to adapt tone to context and distinguishes four kinds of message:

- **Success** messages are celebratory but not over the top.
- **Error** messages are empathetic and helpful.
- **Warning** messages are clear and actionable.
- **Neutral** messages are informative and concise.

An error is therefore meant to show empathy and offer help, while a success message can celebrate within limits. The skill writes and reviews interface text and is published in the anthropics/knowledge-work-plugins repository on GitHub.